A team lead has copied a sample into her company's project and notices that a file generated during setup never shows up as a change to commit. Her colleagues and the build pipeline will also be updating the agent, so she asks whether that file should be shared.

The file is `claude-lock.json` in the sentry-autofix quickstart from anthropics/claude-quickstarts. `ant apply`, run by `./agents/setup.sh`, creates the Claude Managed Agents agent, environment, and vault and records the IDs in this lockfile, which the app reads. The quickstart ignores the file because those IDs belong to the organization of whoever ran the setup. For her own project, the README advises the opposite: commit it, so that teammates and CI update the same resources.